An IT administrator at a regional library network inherited an agent from a colleague who has left. He wants to see whether its tools were switched on for a particular run and what permission setting applied, and the handover notes say nothing about either.

Fetching that run's Managed Agents session with the Claude API's beta Get Session endpoint (`GET /v1/sessions/{session_id}`) shows the tool configuration under `agent.tools`. The example response contains one toolset there:

```json
"tools": [
  {
    "configs": [],
    "default_config": {
      "enabled": true,
      "permission_policy": { "type": "always_ask" }
    },
    "type": "agent_toolset_20260401"
  }
]
```

The toolset's `type` is `agent_toolset_20260401`. It carries a `configs` array, empty in this example, and a `default_config` object holding `enabled: true` and a `permission_policy` of type `always_ask`. He looks at `default_config.enabled` and `default_config.permission_policy.type` in his own session to answer both questions.